**Can I trim thinking blocks from a long history?**

*I thought the Claude API required every earlier thinking block to be sent back or the rest become invalid. Is it really all or nothing?*

No, there are three allowed ways to leave out `thinking` blocks: remove them from the start of the history (oldest first), remove them from the end, or remove all of them. Whatever you keep must be an unbroken run of the original sequence. Given blocks A, B, C and D from separate turns, you could keep C and D, keep A and B, or keep none. The cost is the removed reasoning itself. The blocks you kept remain valid under the preserved-thinking check, which verifies replayed thinking against the conversation that preceded it.